**Structure of a plugin settings file**

A `.claude/plugin-name.local.md` settings file for a Claude Code plugin has two parts. YAML frontmatter, placed between `---` markers, holds structured configuration, and a markdown body below it holds prompts or additional context. The basic template in Anthropic's `plugin-settings` skill shows boolean, string, numeric and list fields in its frontmatter:

```markdown
---
enabled: true
setting1: value1
setting2: value2
numeric_setting: 42
list_setting: ["item1", "item2"]
---

# Additional Context
```